**Unrecognized model IDs: provider formats and Claude apps gateway sign-in**

An unrecognized model ID is one Claude Code doesn't know, such as a gateway alias. In the Amazon Bedrock or Google Cloud's Agent Platform format, and likewise with Claude apps gateway sign-in, Claude Code builds a narrower request for it. Thinking uses a fixed budget in place of adaptive reasoning, and the request has no effort fields and no context management fields. Mid-conversation system messages are still sent.